Closing an in-scope specification proposal (SEP) in the Model Context Protocol's Tasks and Events Working Group does not call for group consensus, but the rationale must be documented. Triage and closure are autonomous decisions of the WG Leads, as are scheduling meetings, arranging their logistics, and setting the priority of proposals inside the group. An in-scope technical design question, by contrast, is settled through consensus of the Working Group.